Slowing down early is better than waiting for a 429 when a scheduled job polls the Compliance API Activity Feed. The rate that matters is the combined one: a second key, another linked organization, or an added concurrent worker all draw from the parent organization's single shared budget of 600 requests per minute. Plan the total to stay beneath that figure. At run time, the signal for easing off before the limit is reached is the response header that reports the budget left in the current window, `anthropic-ratelimit-requests-remaining`.